The baseline for escalation in Anthropic's employment-legal plugin is the team's own shared document when one exists, and a user's personal overrides are gathered through separate questions. To get it, Claude asks for a paste or a link to any escalation matrix or delegation-of-authority policy adopted at team or department level. This request comes after the user names their practice setting in the cold-start-interview skill, the plugin's setup interview in the claude-for-legal GitHub repository.